**`tool_parameters` disappeared from our Claude Code OpenTelemetry events after an upgrade. Bug?**

It was an intentional change. Claude Code 2.1.85, released March 26, 2026, gated `tool_parameters` in OpenTelemetry `tool_result` events behind an environment variable. To include the field, set this in the environment where Claude Code runs:

```
OTEL_LOG_TOOL_DETAILS=1
```

With the gate introduced in that release, `tool_result` events carried `tool_parameters` only when `OTEL_LOG_TOOL_DETAILS=1` was set. If your upgrade crossed 2.1.85 and a dashboard or query depends on that field, an unset variable is the first thing to check. Use `claude --version` to confirm which release your machines run.